# How to Get from a Futures Contract to an Implied Repo Rate with `/analyze-bond-basis`

These are the first four steps of `/analyze-bond-basis`, a command in the partner-built LSEG Financial Analytics Plugin in Anthropic's anthropics/financial-services repository.

**1. Supply the contract.** The command needs a bond future RIC, the code that identifies the contract. Its examples are FGBLc1 for the Euro Bund, TYc1 for the US 10Y Note and FFIc1 for the UK Gilt. You may also give a market data date; if you leave it out, today's date applies.

```
/analyze-bond-basis TYc1
```

**2. Price the future.** Claude is told to pass the RIC to `bond_future_price` and to take five items from the result: the fair price, the identifier of the cheapest-to-deliver (CTD) bond, the delivery basket with its conversion factors, the contract DV01 and the delivery dates.

**3. Price the CTD bond.** The CTD identifier from the previous call becomes the input to `bond_price`. From that result Claude extracts the clean price, dirty price, yield, duration, DV01, accrued interest and coupon. Four quantities are computed at this point: gross basis, invoice price, carry and net basis.

**4. Work out the implied repo rate.** The command directs Claude to call `interest_rate_curve` for the currency of the future, listing first and calculating second. The short-end rate of that curve serves as a proxy for repo. Claude then computes the implied repo rate and compares it with market repo.

Three steps remain after these: tracking the historical basis, adding sovereign credit context and writing the report.